"How big a jump do I need before I believe it?" asks a developer whose parcel-tracking chatbot runs on the Claude API. Her eval marks each answer pass or fail across 25 cases, each run twice.

For a pass-rate metric there is a quick estimate of the noise floor, the half-width of the paired-difference 95% confidence interval. It is roughly `1/sqrt(n·R)`, where n is the number of cases and R is the number of reps per case.

| Cases (n) | Reps (R) | Noise floor |
|---|---|---|
| 25 | 2 | about ±14 points |
| 100 | 2 | about ±7 points |

Her current setup has a floor of about ±14 points, so a 10-point gain falls inside the noise. Growing the set to 100 cases at 2 reps halves the floor to about ±7 points. The formula is an approximation, and it is stated for pass rates.